The CMS Coverage connector gives Claude access to the CMS Medicare Coverage Database. Once it is connected, Claude can search and retrieve National Coverage Determinations (NCDs), Local Coverage Determinations (LCDs), billing articles and coverage policy updates for Medicare Part B services. Its scope stops at Part B. Medicare Part D prescription drug formularies are not included, and neither is Part A inpatient hospital coverage, so questions about those two parts of Medicare fall outside what the connector can look up.